`Environment` is a Claude Tag setting on the Advanced tab of a scope's page, a scope being the Slack root, a paired workspace or a channel. It picks the cloud environment in which the scope's sessions run, and that environment sets the sessions' network access level. A scope with no `Environment` of its own can still run sessions on an environment set on the workspace or on the Slack page.